Before harvest, a vineyard wants evidence that its cellar agent reaches the tank-log tool and that nothing else slips through. One happy chat is all the developer has tried.

For workload authorization grants, the beta feature that lets a self-hosted Claude Managed Agents server get an OAuth access token for an agent, verification is a series of session tests run in order before agents rely on the grant:

1. The allowed agent with only the vault that holds the `wag` credential.
2. The same with no vault.
3. An agent that the authorization server doesn't know, with the same entry and vault.
4. The allowed agent with a test vault adding only an existing scope it can't have.

The servers' logs are then checked for sessions 3 and 4. After any failure, the developer fixes the cause, waits 5 minutes and repeats every step in new sessions.